Spring cleaning at a theater group's IT office: a developer notices two trust entries listed for Claude's connection to the seating-plan tools, figures the older one is stale, and asks for its removal.

Age doesn't settle it. On a Claude Enterprise MCP tunnel, revoke a certificate authority (CA) only after finding that no install uses it, and only when a step or fix calls for it. The moment a CA is revoked, requests fail on any install still using it. They keep failing until an Owner adds that CA again or you replace it.

So build the evidence first: print the CA fingerprint of each install, add any old CA that a proxy might still serve, and have an Owner compare the list with the non-revoked entries under **Certificates**. For a research preview tunnel, this procedure needs release 3.0.0 or later.